So that calling code can single out a failure and treat it differently from the rest, such a failure needs a matchable type or value built on the error design the SDK already has. Adding a type is the second choice: existing ones come first, with room for a dedicated type when several related failures form a family. Whatever error started the failure stays attached as the cause. These requirements appear among the rules shared by every client library in `CLAUDE.md`, the contributor guide of Anthropic's `anthropic-sdk-rust` repository.